A game studio's administrator, Tomás, pushed a model restriction to every company laptop. An animator then started a Claude Code session from her phone and used a model that he thought was blocked.

The laptop file never applied to that session. Claude Code cloud sessions, whether started on the web, on mobile or from the Desktop app, run on Anthropic-managed VMs by default. MDM or managed settings files deployed to a device don't reach those VMs. Tomás needs to put `availableModels`, the allowlist of selectable models, into server-managed settings in the admin console, which cloud sessions do enforce.

Two gaps remain after that change. Server-managed settings are not delivered to Claude Tag sessions. They are also not delivered to sessions on a self-hosted runner that uses Amazon Bedrock or Google Cloud's Agent Platform.